**Q: How do I turn on Buddy in Claude Code?**

Type the slash command `/buddy` inside Claude Code:

```
/buddy
```

That is the starting step given in the claude.com changelog entry that announced Buddy, which reads, "To start, type /buddy in Claude Code." A slash command is one entered with a leading forward slash, so include the `/` when you type it. The same announcement set conditions on who could use it and when: Buddy was "now hatching" on Pro, Max, and Ultra accounts through January 3. Check your plan and the date against those terms before expecting `/buddy` to start it.